**Q: I have a handful of skills now, and I'm curious. How does Claude choose whether to use one in a conversation? Does it start by reading the whole thing?**

Claude starts at the top of SKILL.md, the instruction file every Claude skill needs. That top portion holds the skill's name and what it does. Claude scans this information first and uses it to decide whether or not to load and use the full skill during your conversation. The detailed instructions for doing the task sit below that portion. To see what Claude decided for a given request, open the steps Claude took and look for one that loads the skill.